Automatic append is the step in which the Claude API's beta tool runner, the SDK helper that runs tools and repeats requests, adds the assistant message and the tool results to its history. In the Go SDK this step is unconditional. Other SDKs let code inside the loop suppress it, but the Go runner performs it regardless, and writing to `runner.Params` affects only the next request.

```go
message, err := runner.NextMessage(ctx)
if err != nil {
	log.Fatal(err)
}
if message != nil {
	runner.Params.MaxTokens = 2048 // the append still happens
}
```